`k8s-secret:mcp-tunnel` is the value that `--output` takes when the setup component for MCP tunnels on Claude Platform (research preview) auto-detects that it is running in a Kubernetes pod. It applies to `setup init` and `setup renew-cert` alike. The Helm chart does not fall back on it and passes the release name explicitly:

```bash
--output k8s-secret:<release>
```

Outside a pod, no default exists and the flag is required.